A university library's developer plans to tidy up the network ranges allowed to reach its Claude-based research helper. His idea is to delete anything that looks stale, see who complains, and restore entries as needed.

Restoring may not be possible. With the Admin API's IP allowlist endpoints, in beta under `anthropic-beta: admin-ip-allowlist-2026-10-22`, a removed range can't be added back if it is over the allowlist limits.

Removal is also easy to do by accident. `POST /v1/organizations/ip_allowlist` replaces the whole list, so leaving a range out of `ip_ranges` removes it. Before the cleanup, he should read the list with `GET /v1/organizations/ip_allowlist` and compare its ranges against the allowlist limits. Any range over those limits that the library still needs must stay in every write that he sends.